How to run a migration, debug an on-call issue or match the design system are the kinds of questions that Vercel chose to answer in a form its agents can use. The company wrote this knowledge up as skills and checked it into mini repos set aside for that purpose. Chief of Software Andrew Qu says the practice lets Vercel move much faster, though he labels that claim anecdotal. These repos hold Vercel's internal agent skills.